A contractor has just installed a new coding add-on and is hunting for the command that starts it. He has a Wix app project open and a list of features due this week.

With the Wix plugin for Claude, he starts by making a request. A user asks Claude to build features for their Wix CLI (command-line interface) app, and the plugin's orchestrator skill activates automatically. The orchestrator is the skill that determines the right extension type, spawns sub-agents to implement it, and validates the result.

So the contractor types a plain request such as this one from the plugin's listing:

"Add a backend API endpoint for handling form submissions"

The orchestrator takes it from there. Any manual steps that remain are surfaced at the end of the task.